**What policies does an IAM assumed role need for Claude in Amazon Bedrock?**

*AWS admin here. I'm setting up federated access to Claude on the `bedrock-mantle` endpoint. What goes in the trust policy, and what goes in the permissions policy?*

Create an IAM role scoped to the Claude models your developers should use, then fill in its two policies:

- **Trust policy:** names your identity provider, which can be SAML, OIDC, or AWS Identity Center.
- **Permissions policy:** grants the action `bedrock-mantle:CreateInference`, and only on the ARNs of the models you allow.

With that role in place, developers sign in through the identity provider, assume the role, and sign requests to Claude in Amazon Bedrock with temporary credentials from AWS STS. Those sessions run for a maximum of 12 hours.